Conversations in a homework-help app grow longer with each turn, and the developer wants to log how large the next request to Claude will be before sending it. The TypeScript code already holds the history in a `messages` array and the tutor instructions in a `system` string.

The Claude API's token counting call accepts those same values and reports how many input tokens, the units used for input pricing, they amount to:

```typescript
const countResponse = await client.messages.countTokens({
  model: "claude-opus-5-6",
  messages: messages,
  system: system,
});

console.log(`Input tokens: ${countResponse.input_tokens}`);
```

The method is `countTokens`, found on `client.messages` next to `create`. This pattern passes three parameters: `model`, `messages` and `system`. The result is read from `countResponse.input_tokens`, directly on the returned object, and can then be used to estimate input cost.